**The Enterprise Frontier Safeguards card**

The **Enterprise Frontier Safeguards** card in the Claude Console turns on Enterprise Frontier Safeguards (EFS, in beta) for a Claude Platform workspace. For a workspace you already have, open the Data retention page and switch from **Organization** to that workspace at the top. Select the card first, then your storage, then your own key if you want one, and save. For a new workspace, make the same selections as you create it on the Workspaces page (https://platform.claude.com/settings/workspaces).